**Q: I just started on a private equity team and we're looking at the valuation-reviewer plugin from anthropics/financial-services. When would I reach for its portfolio-monitoring skill, and what do I say to get it going?**

The portfolio-monitoring skill is meant for three situations: reviewing portfolio company financials, preparing board materials, and monitoring covenant compliance, meaning whether a company is staying within the terms of its credit agreement. Its description names the phrases that trigger it: "review portfolio company", "monthly financials", "how is [company] performing", "covenant check" and "portfolio update". In the third phrase, [company] stands for the company's name. If you had a monthly package to go through ahead of a board meeting, for example, asking for a "portfolio update" would match one of those triggers.